Synchronous simple compaction is the recommended shape when a Claude API harness compacts its own history and does not use the `compact-2026-09-04` beta. The recommendation concerns models with preserved thinking, such as Claude Mythos 5.2, where a `thinking` block stays valid only while the content before it is unchanged. Tail-kept compaction and background compaction have no append-only client-side form without that beta. A harness that uses them anyway has two options: send `drop_block` from the swap onward, which loses the reasoning after the edit point, or strip the thinking from the kept turns.